**The etoro connector for Claude**

etoro's official connector, listed on the Claude marketplace, links a person's etoro account to Claude so that they can explore markets through conversation. The listing carries the tagline "Where Our Collective Intelligence Meets Your Claude."

The questions that the connector supports fall into three groups. The first concerns the user's own account: the portfolio, the open positions and the balances. The second concerns prices, both live and historical, across four kinds of asset, namely stocks, ETFs, crypto and commodities. The third looks at other market participants, since a user can ask how Popular Investors are positioned.

All three groups are requests for information, and that matches the limit that the listing sets. The connector is read-only. It cannot place, close, copy or transfer. A user can therefore discuss an open position with Claude at length, but the connector gives Claude no way to close that position.

Trading takes a separate route. When a user wants to trade, Claude sends them to etoro, in either the app or the web version, and the user reviews and confirms the trade there. The conversation with Claude is where the account and the markets are examined, and etoro's own app or site is where a trade is confirmed.